The backend of a recipe-planning app starts agent sessions for its users. Its developer has been reusing whichever Claude key the company already had, and he wonders how the service ought to prove its identity without gaining access to other teams' work.

For a Claude Managed Agents (beta) deployment, the way an application authenticates to the Claude API has a recommended order of preference. The first choice, where he can use it, is a Workload Identity Federation rule enabled in one workspace only. If that is not possible, the fallback is an API key scoped to one workspace.

Both options confine the application's access to a single workspace. Anyone using Claude Models on Google Cloud (Anthropic managed) should check how access through Google Cloud IAM works before relying on workspaces to limit access.